**The 200 response of Get Google-Managed Project Data Controls**

Get Google-Managed Project Data Controls, a beta Claude API endpoint for Claude on Google Cloud's Agent Platform, returns five top-level fields: `cmek` (customer-managed encryption keys), `project_number`, `storage` (customer-owned buckets), `type` and `updated_at`. A control whose type is `disabled` can still list retired entries.

```json
{
  "cmek": {
    "retired_keys": [
      {
        "expires_at": "2019-12-27T18:11:19.117Z",
        "external_key_id": "ekey_01SDCCSbTxrXDpWc1phhtcfK",
        "region": "us"
      }
    ],
    "type": "disabled"
  },
  "project_number": "123456789012",
  "storage": {
    "retired_buckets": [
      {
        "bucket_name": "bucket_name",
        "expires_at": "2019-12-27T18:11:19.117Z",
        "project_number": "project_number",
        "region": "us"
      }
    ],
    "type": "disabled"
  },
  "type": "google_managed_project_data_controls",
  "updated_at": "2019-12-27T18:11:19.117Z"
}
```